The `auto` permission policy in Claude Managed Agents (beta) is not a human checkpoint. It has the server evaluate each tool call, and a call that the server allows is reviewed by no person. The effects of such a call might not be reversible. Where someone has to look at a tool's calls before they run, configure `always_ask` on that tool, so that each call waits for approval.